**Q: For a dashboard on Claude Science, I want to know how much people chat and how often skills get run. Which API fields give me that, and can I trust both for plugin users?**

Both fields are in the `science_metrics` object of the Claude Enterprise Admin API, available on Enterprise plans only:

```
GET /v1/organizations/analytics/users
```

`message_count` is the number of messages sent in Claude Science sessions, and `skills_used_count` is the total number of skill invocations in Claude Science sessions.

They differ in coverage. Use of the Claude Science plugin in Claude adds to skill counts, but message counts cover only the standalone Claude Science desktop app, which has closed. For members working through the plugin, `skills_used_count` reflects their activity and `message_count` doesn't.